**Claude Tag in Slack: "Still waiting for available capacity"**

Claude Tag, the Claude app you mention as `@Claude` in Slack, can post this in a thread: "Still waiting for available capacity — your request is queued and will start automatically. Replies in this thread are picked up automatically." The message confirms that Claude's session for your request exists and is waiting for capacity to run it. It normally starts by itself within a few minutes. The timing differs if your organization runs Claude's sessions on its own infrastructure, because then the wait lasts until that infrastructure starts the session.